An application still pinned to an older Claude model may be able to cut its bill by moving forward a generation or two within its tier, often pairing the newer model with lower effort. The outcome varies. On one research benchmark, Claude Fable 5.2 cost less per task than Claude Fable 5.1 but scored lower, and on a coding benchmark its default effort cost more per solved task. Only a measurement on the application's own workload shows which way it goes. This is the practice of checking for an upgrade before a step-down.